Ahead of a meeting with his accountant, Ray, a high-school coach, wants to know what a retirement analysis from Claude would actually contain, so he can decide whether it is worth an evening.

An analysis by Claude Opus 5.5 can open with a financial snapshot of income, savings by account type, spending, savings rate and estimated Social Security benefits. Monte Carlo results follow, based on historical return distributions: an estimated success rate, the median portfolio at key ages, and the 10th-percentile downside. It can flag vulnerabilities such as sequence-of-returns risk, where a bear market early in retirement hurts far more than the same downturn a decade later. It can also name the strategies with the largest modeled impact. The Monte Carlo figures shift meaningfully when the assumptions change, and Ray should review any strategy with his CPA before acting.